**Telling a noisy install from a broken one**

Gareth provisions developer laptops with a script that installs Claude Code plugins. Some plugins run an install command of their own, and his script searches the output for the word "error" to guess whether that command worked. Harmless warnings set off false alarms.

Machine-readable results answer this directly. Claude Code 2.1.330 (November 20, 2026) added two fields to the results of `claude plugin install --json`:

- `commandPrinted` is true when the plugin's install command wrote to stderr, the standard error stream.
- `commandFailed` marks an install command that exited with an error, was killed or timed out.

Gareth adds `--json` to his install call and parses the result. He raises an alarm on `commandFailed`, and treats `commandPrinted` only as a sign that the command wrote something to stderr.